The review-reputation skill in Anthropic's Small Business plugin has the business owner approve public replies to customer reviews individually. Its response-patterns reference states the rule and the risk together: "Approve one at a time. A batch approval on eight public responses is how a wrong one goes live." Each draft that Claude prepares therefore gets a decision of its own from the owner.